**Is Claude Enterprise user management its own API?**

*I've scripted the Admin API for a Claude Console organization before. I assumed claude.ai Enterprise had an entirely separate API that I'd have to learn.*

It doesn't. Both organization types use the one Admin API under `https://api.anthropic.com/v1/organizations/`. The member and invite endpoints that you called for Claude Console are the same ones a Claude Enterprise organization calls, though they follow Enterprise behavior there, including Enterprise organization roles.

What differs is the subset each type can reach. Group endpoints and custom-role endpoints belong to the Admin API as well, but only Claude Enterprise organizations have them. The two types also authenticate with different Admin API keys: for Claude Enterprise, you need an Enterprise Admin API key whose scope matches the request.